**Required shape of `repository_url`**

`repository_url`, sent to `validate_repository` in the Claude Enterprise Plugins API, must look like `https://github.com/{owner}/{repo}`, optionally ending in `.git`, with no credentials and at most 2,048 characters. Python SDK example:

```python
client = anthropic.Anthropic()

report = client.organization.plugin_marketplaces.validate_repository(
    repository_url="https://github.com/example-org/claude-plugins",
)
```

The endpoint returns `400` for a missing URL, another host, a longer path such as `/tree/main`, or a port other than 443 or 80. An extra body field or a body that is not a JSON object also gets `400`.